**Q: Claude Code's "would be spawned with zero tools" error sorts my subagent's tool entries into groups. How do I read them?**

Each failed entry in the subagent's `tools` list falls into one of three groups:

* **Unrecognized**: no tool has that name. The cause is usually a typo, such as `Grpe` in place of `Grep`.
* **Not available to subagents**: the tool exists, but subagents can't use it. Foreground-only tools land here when the subagent would run in the background, which is the default.
* **Matched no tools in this session**: the entry is valid, but nothing matches it right now. Examples are `mcp__github__*` while no GitHub MCP server is connected, and `Agent` for a subagent at the depth limit.

An `Agent` entry is reported in the third group rather than the second.